A fund's vice president has a buyout workbook open in Excel and wants Claude to fill in the calculations right there, in the live file. For this case, an Office Add-in or Office JS environment, the lbo-model skill in Anthropic's anthropics/financial-services repository tells Claude to use Office JS directly and not Python/openpyxl. Code runs inside `Excel.run(async (context) => {...})`, and formulas are written like this:

```js
range.formulas = [["=B5*B6"]]
```

Anything that should be a calculation goes through `range.formulas`, never `range.values`, since the skill's rule of formulas over hardcoded numbers applies here too. No separate recalc step is needed, because Excel recalculates natively in the live workbook. The skill's examples for LBO (Leveraged Buyout) models are mostly in openpyxl, and the same principles carry over once the API calls are translated.